A quality manager is asked whether scrap got better or worse this week. Two days had incomplete exports, and she doesn't want to quote a change without saying how much data is behind it.

The week-over-week movers on the morning-plant-pulse dashboard, part of Anthropic's Claude for Manufacturing plugin, compare the seven production days ending on the report day with the seven days before. Only `data_complete` records are used. All four metrics are covered: output against plan, OEE by component, downtime minutes and scrap dollars.

Each mover names the metric, last week's value, this week's value and the change. It also says how many of the seven days each side rests on, such as *"5 of 7 days"*, which is the caveat she needs. When the earlier window has no complete record, the section is skipped and the page says why.